**Does `earnings-preview-single` in the S&P Global plugin for Claude produce a one-pager covering a whole group of companies?**

It does neither of those things. The `earnings-preview-single` skill generates a concise equity research earnings preview that runs 4-5 pages, and it does so for a single company. According to the skill's description in the S&P Global plugin's listing, it analyzes four inputs to build the preview: the most recent earnings transcript, the competitor landscape, valuation and recent news. The one-page output that spans several companies or sectors belongs to a different skill in the same plugin, `funding-digest`, which makes a PowerPoint slide on funding rounds and capital markets activity.